**Habits from the Claude API that don't transfer to Claude Models on Google Cloud (Anthropic managed)**

Developers who arrive from the direct Claude API bring routines that this platform, Anthropic's API served through a Google Cloud project, handles differently. The table pairs each habit with what works here.

| Habit | On this platform |
|---|---|
| Sending `x-api-key` in raw HTTP | Omit it; send `Authorization: Bearer <Google access token>` |
| Sending `anthropic-workspace-id` in raw HTTP | Omit it; the URL contains the workspace ID |
| Setting `ANTHROPIC_WORKSPACE_ID` or `--workspace-id` for `ant` | Remove both, since the header they produce is refused |
| Keeping `ANTHROPIC_API_KEY`, `ANTHROPIC_AUTH_TOKEN` or `ANTHROPIC_PROFILE` exported while using `ant` | Unset them, because each takes priority over the Google Cloud settings |
| Running `ant beta:worker` | Not supported |

The priority problem in the `ant` CLI reaches further than those three variables. Anthropic's Workload Identity Federation settings also override the Google Cloud configuration: `ANTHROPIC_FEDERATION_RULE_ID`, `ANTHROPIC_ORGANIZATION_ID`, `ANTHROPIC_SERVICE_ACCOUNT_ID`, `ANTHROPIC_IDENTITY_TOKEN` and `ANTHROPIC_IDENTITY_TOKEN_FILE`. So do three flags, `--profile`, `--api-key-stdin` and `--auth-token-stdin`, which must be left off the command line.

The two workspace rows share one idea. Here the workspace travels in the path of the request, so a header naming it is wrong whether a developer writes it by hand in raw HTTP or lets `ant` add it through its general workspace settings.